**Agent loop: the final implementation step for computer use**

The agent loop is the last of the four steps in implementing Claude Platform's computer use tool yourself with `computer_toolset_20260801`. It wraps your action handlers and your tool call processing. On each pass it runs the member tool calls in Claude's response, meaning `tool_use` blocks for actions such as `screenshot` or `left_click` that carry `"toolset_name": "computer"`. It then sends the matching `tool_result` blocks back through the Claude API and reads the next response. The repetition ends when Claude returns no member tool calls.